**Who sees web searches made from the Claude Science desktop app?**

Anthropic and a third-party search provider. The Claude Science desktop app sends web search queries to Anthropic, over TLS and signed in with the member's Claude account. Anthropic's web search service then runs them through a third-party search provider, which is listed among Anthropic's subprocessors at anthropic.com/subprocessors. Admins should know that there is no organization setting for web search. Access to the standalone app ended on December 16, 2026 (January 8, 2027 for Enterprise), and Claude Science is now in Claude.